Owen, a freelance developer, lost a laptop that had one of his organization's Claude credentials saved on it. He is on a borrowed machine with only a terminal and wants that credential dead right away.

A single curl command to the Claude API's Revoke API Key endpoint does it. The request is a POST with an empty body, hence `Content-Length: 0`:

```bash
curl https://api.anthropic.com/v1/organizations/api_keys/$API_KEY_ID/revoke \
    -X POST \
    -H 'Content-Length: 0' \
    -H 'anthropic-version: 2026-10-21' \
    -H "Authorization: Bearer $ANTHROPIC_API_KEY"
```

`$API_KEY_ID` holds the ID of the key to revoke, and `$ANTHROPIC_API_KEY` is sent as the bearer token in the `Authorization` header. Owen double-checks the ID first, because revocation is permanent and can't be undone. If curl shows a 5xx error, the key might still work, and he runs the command again.